A hospital volunteer coordinator needs a one-time speech for an appreciation dinner. She asks Claude to "write a speech thanking volunteers" and gets something bland that could suit any event.

She doesn't need a saved procedure for a single speech; a well-written prompt handles one-off work. The useful habit, drawn from building Claude Skills but worth keeping beyond them, is to name three things whenever handing Claude work that matters: the format, the tone, and an example of what good looks like. She asks again for three short sections, a warm voice aimed at retirees in the audience, and pastes last year's speech that went over well.

If she finds herself naming the same three things for the same task twice, that is the cue to package them into a Claude Skill, which Claude then applies automatically when the task comes up.